**Questions and answers: credentials and access in the Managed Agents quickstarts**

Several Claude Managed Agents projects in Anthropic's claude-quickstarts repository show how credentials and access are handled.

*Where does Managed Agents: Sentry Autofix keep its credentials?*
They stay in a vault outside the sandbox. The sandbox also has no route to the open internet, and each session runs under a hard spend cap. Setup for this project happens in Claude Code with Sentry's Agent Plugin.

*Which quickstart shows a vault credential being placed at a particular spot in a request?*
Managed Agents: Road Trip Planner does, using `injection_location` to inject vault credentials at a specific request location. The project is a national-park road trip planner written in Next.js directly on a Managed Agents session, with no chat framework and no database. Credential injection is one of four API features it shows on one screen. The other three are token-by-token streaming with `event_deltas` on the session event stream, a per-session model override with `agent_with_overrides`, and a `multiagent` coordinator that passes its draft to a reviewer agent in a session thread.

*What restricts a bearer-token holder in the Managed Agents: MCP Server (TypeScript) quickstart?*
An agent allowlist limits what that holder can reach. The same server offers a tool named `wait_for_idle`, which converts a session's event stream into one request/response call.

*How is the Managed Agents: Linear agent installed?*
Installation goes through Linear OAuth with `actor=app`. The agent is backed by a Claude Managed Agent, and people can @mention it or assign it in Linear.